# Case review: two defects from Run 2

The Claude Code Migration Kit's `templates/RULEBOOK.md` is a template for the rulebook that implementers, reviewers and fixers read before touching code in a language migration. Its meta-rule holds that any question two agents could answer differently gets its answer written into the file. Two entries in the template cite defects from the kit's Run 2 as evidence.

**Defect one: the underscore.** The template notes that target languages' "is alphabetic" helpers disagree with C's `isalpha()` on underscore and on locale. In Run 2, `_` was accepted at the start of an identifier, and the error offsets came out one byte off. An example row in the mapping table, meant for migrations from C-family languages, advises deciding the identifier-start set and the continuation set explicitly and never reaching for the target's helper unchecked.

**Defect two: the shared sentinel.** Original code often returns the same sentinel value (NULL, None, -1) for an allocation failure and for a structural error. Run 2 collapsed the two into one target construct and got wrong error positions. The rule sweep that followed fixed three more sites, none of which was covered by a test.

The template's error-recovery rule forbids that merge. An allocation failure aborts the operation. A structural error is recorded, and the function returns whatever partial result the original code returned. To keep the distinction on record, every guard row in the inventory, the site-by-site table templated in `templates/inventory.tsv`, states its kind as either `allocation-guard` or `precondition-guard`.